A bakery's planning agent asked how much flour is in stock, and the shop's Java backend has looked it up. The number now sits in a variable, and the developer needs the right object to carry it back.

The Java SDK's event for returning custom tool output to a Claude Managed Agents session is `BetaManagedAgentsUserCustomToolResultEventParams`. A custom tool is one that the client runs itself.

```java
import com.anthropic.models.beta.sessions.events.BetaManagedAgentsUserCustomToolResultEventParams;

var result = BetaManagedAgentsUserCustomToolResultEventParams.builder()
    .customToolUseId("sevt_abc123")
    .addTextContent("Flour in stock: 12 sacks.")
    .build();
```

`.customToolUseId(...)` takes the id of the `agent.custom_tool_use` event that requested the lookup, and `.addTextContent(...)` takes the output text. Before building it, the backend checks that event's `evaluated_permission`. An `ask` is confirmed before the tool runs, and this result event is never sent for a call evaluated as `deny`.